**`started_by_user` on a Compliance API remote session**

`started_by_user` names the user who initiated an agent-owned remote session, for example by mentioning Claude in Slack or via a scheduled trigger. Remote sessions are Cowork sessions that run in Anthropic-managed cloud environments, listed by `GET /v1/compliance/apps/sessions/remote`. The field is an object with `id` and `email_address`, or null. It is null in two cases: for user-owned sessions, where the session's `user` is the one who started it, and for agent sessions that have no human initiator.